**Which request formats can a self-hosted Managed Agents server speak to a gateway?**

With `inference.provider` set to `gateway`, a self-hosted Claude Managed Agents server offers three values for `inference.gateway.format`. Pick the one that matches what your model gateway accepts:

| Gateway accepts | `inference.gateway.format` |
| --- | --- |
| Claude API requests, but with short-lived tokens, a credential in another header, or its own model IDs | `anthropic-messages` |
| Amazon Bedrock's InvokeModel format | `bedrock-invoke` |
| The `rawPredict` format of Claude Models on Google Cloud (Google managed) | `vertex-raw-predict` |

A gateway that takes plain Claude API requests with one long-lived credential needs none of these. Keep the default `anthropic` provider for it and set `ANTHROPIC_BASE_URL` to its address.